**On `bedrock-runtime`, where does the `compact-2026-09-04` beta go? I've only ever enabled it on the Claude API.**

It goes in the request body. On Amazon Bedrock's `bedrock-runtime`, keep-tail compaction is available through the InvokeModel API, and the beta is sent in the body of the InvokeModel request. Keep-tail compaction summarizes a conversation's older turns with on-demand compaction and resends the most recent turns word for word after the summary.

The feature is in beta there, as it is on the other platforms that offer it: the Claude API, Amazon Bedrock, Claude Platform on AWS, Claude Models on Google Cloud (Google managed) and Microsoft Foundry. The supported models differ between platforms, so confirm that yours is offered on `bedrock-runtime`.